The YAML settings file is the one file from which a self-hosted Claude Managed Agents server reads its settings. Credentials are excluded from it without exception. The server obtains them from its environment in one of two ways: through environment variables, or through the identity that the cloud provider attaches to the host machine. Running the server at all requires access to self-hosted Claude Managed Agents, which an organization requests from its Anthropic account team.